**Q: Does `claude --teleport` work from a fork? And what about remotes that use an SSH host alias?**

A fork doesn't work. You must run `claude --teleport` from a checkout of the same repository that the Claude Code cloud session uses. From a checkout of a different repository, Claude Code shows an error naming both the session's repository and your checkout's.

SSH host aliases can work. With a remote such as `git@work:owner/repo.git`, Claude Code can't parse the remote into a hostname, so it asks you to confirm. It accepts the checkout when the owner and repository name in the remote match the session's repository.